**`permission_policy` for custom tools (TypeScript)**

A `permission_policy` lets you require approval for Claude's calls to a custom tool, or block those calls, in the TypeScript Claude Agent SDK. You add it for the tool to the config object that `createSdkMcpServer()` returns. That function wraps your custom tools in the SDK's in-process MCP server, so the policy is attached after the server has been created.